Before signing off on a model change, the lead engineer of a fleet-maintenance agent asks whether Anthropic's comparison of Claude Haiku 4.5 and Claude Haiku 5.5 in Claude Managed Agents gave both models the same amount of reasoning. It did not. In the October 2026 test of 79 scripted tasks, Anthropic set Claude Haiku 5.5's effort to `medium` and sent no thinking setting and no output limit for either model. Thinking therefore followed Managed Agents' own settings for each model: Claude Haiku 5.5 used thinking in 59% of requests and Claude Haiku 4.5 in 22%.

The results describe each model as served, which is what a team that leaves those settings alone is comparing. They are not a comparison at equal settings, so the engineer's report should not credit the whole difference in pass rate or cost to the models under identical configuration.